About one in three of the bugs that caused past claude.ai incidents would have been caught by the automated processes Anthropic now has in place, the company determined. A second figure concerns review coverage: substantive comments now appear on 54% of pull requests, up from 16%. That growth followed rising trust in the review agents' findings, which came from making the agents write a proof of each finding's validity. Both numbers come from Jason Clinton, Anthropic's Deputy CISO, in "How Anthropic secures its AI-native software development lifecycle" (July 21, 2026).